In a newsroom fact-checking app, helper agents request tools, and editors keep seeing approval prompts for helpers that have already stopped. With Claude Managed Agents, when the server closes a subagent's call, the session stream may show just the status of that subagent's thread. The Python reference tool loop (`anthropic` 2.19.0+, Python 3.11+) therefore cleans up by thread:

```python
def drop_thread(thread_id: str) -> None:
    for call in list(calls.values()):
        if call.session_thread_id == thread_id:
            del calls[call.id]

match event.type:
    case "session.thread_status_idle":
        if event.stop_reason.type != "requires_action":
            drop_thread(event.session_thread_id)
    case "session.thread_status_terminated":
        drop_thread(event.session_thread_id)
```

`calls` holds tracked tool-use events by ID. A terminated thread always loses its calls. An idle thread loses them unless its stop reason is `requires_action`, in which case they stay tracked. The loop then cancels tasks for removed calls, including open prompts.